**Asking a question without disturbing a Claude Desktop session**

Midway through a task in Claude Desktop's Code tab, you might want a piece of code explained, an assumption tested, or an idea explored, while leaving the main conversation on course. The answer should draw on all that the main thread contains so far, yet not be inserted into it automatically. The feature that works this way is the side chat.